To show that oncall-kit finds a team's own failure classes instead of presuming the ones typical of CI, Anthropic's example setup run deliberately covers a different domain: payments and checkout at an invented web shop. That run's filled-in standing on-call policy, for the channel `#checkout-oncall`, is marked fictional, so its numbers, teams and dates serve only as illustration. It is stored in the anthropics/oncall-kit repository on GitHub as `examples/run1-webshop/ONCALL.md`.